**Question:** Does hitting the shared spend cap freeze every thread of a Managed Agents multiagent session at the same instant? My dashboard logic depends on a single clean stop.

**Answer:** It doesn't, so adjust that logic. In Claude Managed Agents (beta), a multiagent session's budget is one ceiling shared across threads, but the threads pause independently as that ceiling is reached. One thread may already be paused at `budget_reached` while a sibling is still finishing the model request it had in flight. The platform stops issuing new model requests at the cap and lets a request already in flight complete, which is also why the session's final list cost (its consumption priced at public list rates) can end up a fraction past the budget.